**The `QUESTION` variable in the support bot example**

`QUESTION` is the customer message variable in the Acme Corporation support bot template from the Claude Cookbook notebook "Generate synthetic test data for your prompt template", which sets its model to `claude-sonnet-5-5`. Claude's plan for this variable says a good test question draws on more than one policy section and includes a wrinkle, for instance an item bought on sale or a return outside the window. The stated purpose is to check whether the bot reads the policies carefully instead of just matching keywords.